During code review at a company that builds a garden-planning chat, a new hire flags a startup call as a bug: it asks Claude for a one-token answer and never looks at the result. The call was deliberate. It loads the long planting guide into the Claude API prompt cache, the store of already-processed prompt prefixes, so the first gardener does not wait on a cold write.

Changing `max_tokens: 1` to `max_tokens: 0` removes the confusion, because the intent becomes unambiguous. A request that allows no output exists only to write the cache at its `cache_control` breakpoint, and it produces no reply. The response comes back immediately with `content: []`, `stop_reason: "max_tokens"` and a populated `usage` block. The placeholder user message can be any non-whitespace string; it is read during prefill but never answered. The breakpoint belongs on the shared system prompt, not on that placeholder.